Someone working back and forth with Claude Fable 5 may want quicker turns, or may notice jobs that get done but run longer than they need to. Stepping down from `high`, the level for most tasks, is the recommended response in both cases. Routine work fits `medium` or `low`, where Claude Fable 5 often still outperforms prior models running at `xhigh`. Its own `xhigh` level is kept for the workloads most sensitive to capability. All of these are values of the effort parameter.